Suppose a Ruby tool needs Claude to summarize log files. Ruby has an SDK from Anthropic that supports the Claude API, and it ships as a gem. The developer fetches it once from the shell and loads it at the top of the file that talks to Claude. Both steps use the same lowercase name, `anthropic`:

```bash
gem install anthropic
```

```ruby
require "anthropic"
```